Priya is building a chat window for her tutoring app in Python, and she wants Claude's answer to appear bit by bit while it is being written. Her loop over `query()` never sees any partial updates.

The Python Agent SDK (`claude-agent-sdk`) delivers partial message updates during streaming as `StreamEvent` messages. They arrive only when `include_partial_messages=True` is set in `ClaudeAgentOptions`, so Priya has to switch that option on. The class is imported from `claude_agent_sdk.types`.

```python
import asyncio
from claude_agent_sdk import query, ClaudeAgentOptions
from claude_agent_sdk.types import StreamEvent


async def main():
    options = ClaudeAgentOptions(include_partial_messages=True)
    async for message in query(prompt="Explain fractions", options=options):
        if isinstance(message, StreamEvent):
            print(message.event)


asyncio.run(main())
```

Without the option, the `isinstance` branch never runs, because the SDK sends no `StreamEvent` at all.